**HIPAA status of Claude Managed Agents if I host the sandbox myself?**

Not eligible. Self-hosted sandboxes in Claude Managed Agents, a beta feature that runs an agent's tool calls on infrastructure you control, are not eligible for HIPAA.

The ineligibility isn't specific to self-hosted sandboxes. It applies to all Managed Agents sub-features, so switching between an Anthropic-managed cloud sandbox and your own sandbox leaves the status unchanged. With a self-hosted sandbox, Anthropic continues to run the agent and to receive tool inputs and outputs. The HIPAA status applies to the `/v1/agents`, `/v1/sessions`, and `/v1/environments` endpoints.